A gym chain retired its old class-roster agent, and the weekly roster job vanished with it. Meanwhile, its membership-renewal job still fires on time but yields nothing.

Both jobs are scheduled deployments on self-hosted Claude Managed Agents, which start sessions on a schedule. The deployment's state decides the fix, so begin by checking the state and the error in its runs.

The roster job shows as archived. The server archives a scheduled deployment once its agent is archived. To resume rosters, create another scheduled deployment that points to an active agent.

The renewal job shows as active, with an error in its runs. Nothing needs recreating or unpausing, because the schedule carries on. Each run will keep failing, though, until the developer fixes the error that the runs report.